Push-based versus pull-based, in Claude ticket routing, is a distinction about the initiator. Under push-based integration the support ticket system acts first, triggering your code by sending a webhook event to your routing service. Under pull-based integration your own code acts first: it runs on a given schedule, pulls the latest tickets and routes them at pull time. The routing script is wrapped in a service in both cases.